**What is the crc.md file in the Zoom plugin for Claude?**

It is the Zoom plugin's REST API reference for the Zoom Conference Room Connector (CRC) API. The plugin sits in Anthropic's knowledge-work-plugins GitHub repository under `partner-built/zoom-plugin`, and the file's path inside the plugin is `skills/rest-api/references/crc.md`. The file calls itself the authoritative endpoint inventory for Conference Room Connector and says that it mirrors the official Zoom API Hub OpenAPI document for that product area. Its content is a set of tables that give each endpoint's HTTP method, path, summary and operation ID, grouped by tag.